Anthropic's maintenance role handles deletes under two prefixes, `slab/` and `media/`, in an Amazon S3 bucket used as customer-owned storage for Enterprise Frontier Safeguards (EFS, beta) on Claude Platform. For `slab/` there's a condition on timing: Anthropic removes an object only when everything inside that object has passed its retention period. If any part is still within retention, the object isn't deleted yet.